**`subkind` on a task-notification origin (TypeScript Agent SDK)**

`subkind` is an optional field on the `origin` of a `task-notification` message in the TypeScript Agent SDK, where `origin` records a user-role message's provenance. It marks what raised the notification. Claude Code fills it in when Anthropic servers verified where the notification came from, or when your application declares the message as a scheduled run. The field needs Claude Code v2.1.213 or later, and declaring a run yourself needs TypeScript Agent SDK v0.3.280 or later. Values include `scheduled-trigger`, `peer-send-message` and `external-event`.

```typescript
{
  kind: "task-notification";
  subkind?: "scheduled-trigger" | "peer-send-message" | "external-event";
  fireReason?: string;
  runId?: string;
}
```